**Getting Claude to do the Claude Fable 5.2 upgrade for me**

*We have a big codebase and I'd rather not hunt down every incompatible call by hand. Can Claude handle it?*

Yes, through the `/claude-api` command. This prompt migrates an existing project:

```text
/claude-api migrate this project to claude-fable-5-2
```

To find out what would break while leaving your files untouched, use this one:

```text
/claude-api list what breaks moving to claude-fable-5-2. Don't edit code.
```

The first prompt asks Claude to carry out the migration, and the second asks only for a list of problems. On a large codebase you can run the check first to see the scope, then run the migration.